**Say I kick something off with Claude in a Chrome tab and then have to run out the door. Can I wrap it up on my phone?**

You can. Anthropic says that a task started in a browser tab through the Claude in Chrome side panel can be finished later in the Claude mobile app, and the same holds for the Claude desktop app and the Claude web app. This came with the announcement that the side panel is now a Claude Cowork session, in which browser conversations are saved to your history. Anthropic illustrated the idea with an image of the Chrome side panel and the desktop app displaying the same invoice summary.